Claude loses sight of both your terminal commands and your open tabs in the Claude Code extension for VS Code under two kinds of configuration. The first is a session that skips feature flags, as happens on Amazon Bedrock, so consider whether you are using a third-party provider or have telemetry switched off. The second is having a process wrapper defined through the extension setting `claudeProcessWrapper`.